**Q: I assumed Hebbia couldn't pull covenants out of credit agreements until Claude Fable 5. Is that right?**

Not quite. With earlier Claude Sonnet and Opus models, Hebbia's Matrix product could already extract and synthesize a credit agreement's covenants, the dense protections a lender writes in for itself. As of July 2026, Hebbia was using Claude Fable 5 to reach for the rest of the job: the multi-step analysis built on those covenants. That means comparing them against live monitoring data, flagging risks, and going as far as a first draft of the covenant review and an internal memo. Credit firms used to pay outside teams a great deal to produce that review by hand.